An operations dashboard for a veterinary appointment service should label every failed Claude API call by kind. Calls come from a Python worker and a TypeScript web server, and the developer expects to maintain two separate lookup tables.

One table is enough, since the Anthropic Python and TypeScript SDKs share these exception class names. Only the prefix changes: `anthropic.` in Python and `Anthropic.` in TypeScript.

| Failure | Class |
|---|---|
| 400 | `BadRequestError` |
| 401 | `AuthenticationError` |
| 403 | `PermissionDeniedError` |
| 404 | `NotFoundError` |
| 422 | `UnprocessableEntityError` |
| 429 | `RateLimitError` |
| 500 and above | `InternalServerError` |
| Network failure | `APIConnectionError` |

A mistyped model ID, which returns 404, is therefore `anthropic.NotFoundError` in the worker and `Anthropic.NotFoundError` on the server. The base classes are not fully shared: both SDKs have `APIError`, while `APIStatusError` exists in Python and not in TypeScript.